To split work between software and student in a balanced way, a law school clinic can have the skill supply the structure, the student supply the substance, and the skill respond with feedback. That arrangement is the "guide" posture, the default of three pedagogy postures (the other two are assist and teach) that a supervising attorney picks from. The `build-guide` skill, which offers the choice in the legal-clinic plugin of the anthropics/claude-for-legal repository, says guide is where most clinics start.